A solo founder, Amara, has just finished a branch that adds a login form and a search box backed by a database query. She has no second developer to ask whether she opened a hole, so she rereads her own code and hopes.

Claude Code's `/security-review` command looks for such holes. It analyzes the changes on the current branch for security vulnerabilities and identifies risks like injection, auth issues, and data exposure. Amara runs it while her feature branch is checked out.

```
/security-review
```

Its scope is the diff between her branch and origin's default branch, so it reviews what the branch changed. For that comparison the repository needs an `origin` remote. A purely local repository without one doesn't meet the requirement. If the review fails with an `ambiguous argument` error, Claude Code's error reference covers that case.